# Glossary: linked billing terms and the refusals attached to them

These entries cover linked billing on the Claude API, a beta feature in which an app's requests can be paid for by a customer's Claude organization.

**Customer's access token.** An OAuth token that the app holds for a linked customer. Some endpoints don't take it. Message Batches is one example: a request made there with the token returns `403 permission_error`, with no error code, and has to be sent as the operator service account.

**Operator service account.** The service account that operates your OAuth app. It is the credential for requests that you pay for.

**Billable code execution features.** Features that can't be charged to a customer. A request that uses them while billing a customer returns `400 invalid_request_error`. Send it as the operator service account, billed to you.

**Customer-billed request in a batch.** A request inside a Message Batch that tries to bill a customer. The failure appears in that request's batch result, which is `errored` with `invalid_request_error`. The fix is to send the request billed to you.

**Organization limited to billing customers.** An organization that Anthropic has restricted so that it can't pay for requests itself. The "billed to you" fixes in the two entries above don't work for it. Message Batches are closed to it altogether, and creating a batch returns `403 permission_error` with no error code.

**Paying Anthropic directly.** A requirement on your own organization. If Anthropic doesn't bill your organization directly, it can't bill customers on your behalf, and you receive another codeless `403 permission_error`. Bill customers from an organization that does pay Anthropic directly.

Three entries share the same status and type, so check the credential, the endpoint and your organization's standing to tell them apart.